Project, zone and instance details travel inside a Google Kubernetes Engine (GKE) identity token fetched with `format=full`, as the claims `google.compute_engine.project_id`, `google.compute_engine.zone` and `google.compute_engine.instance_name`. They are useful when only one cluster or node pool should receive Claude API access through Workload Identity Federation (WIF). Write the test as a Common Expression Language (CEL) expression, for instance:

```text
claims.google.compute_engine.project_id == "my-project"
```

The place for it in the Anthropic federation rule is the `condition` matcher.